**Organization instructions as a pointer to the AI use policy**

Organization instructions, found in Claude under Organization settings > Organization and access > Organization instructions, can tell Claude where a nonprofit's AI use policy is stored. An Owner adds a line such as: "Our AI use policy is the document called AI use policy in the shared Policies folder". This helps the AI use policy lookup skill in the Claude for Nonprofits plugin. Without that line, Claude asks where the policy lives the first time a staff member uses the skill.